Three tickets sit in the backlog of a car-sharing app's in-trip assistant. It should act as a roadside helper after a breakdown report. It should stop suggesting trip extensions once the car is booked by someone else. It should know the driver's timezone, which the app looks up only at pickup.

One mechanism in Claude Managed Agents (beta) covers all three: the `system.message` event, which adds system-level context to a session already in progress. The tickets match its typical uses:

- **A different persona:** the switch to roadside helper.
- **Revised constraints:** no more extension offers.
- **Context fetched at runtime:** text such as "The user's current timezone is America/New_York."

In each case the app sends an event of type `system.message` with the guidance as text items in `content`. The context holds for that turn and all later turns. The agent's primary model must support the event, or the API rejects it.